**Q: What name does the Claude for Financial Advisors rebalance review give a portfolio it saves, and why do they pile up?**

Anthropic's portfolio-rebalance-review skill builds it on the analytics platform as a saved household with this name pattern:

```
"{Household Name} — Rebalance Review {YYYY-MM-DD}"
```

The entries are dated and accumulate by design. The skill says the analytics platform is not a system of record and its portfolios are point-in-time artifacts, so each review keeps the data its own figures were computed against. Names are never reused. They must be unique among the advisor's saved portfolios and households, compared trimmed and case-sensitively, which is why a second run on the same day adds a short distinguishing suffix.